Faster onboarding is listed as a common application of agentic coding tools in Anthropic's article "How to scale agentic coding across your engineering organization." New engineers can query codebases directly to understand architecture, dependencies and implementation patterns. According to the article, this practice complements traditional documentation, and it reduces the time that passes before new hires contribute meaningfully.